`@beta_async_tool` turns an async Python function into a custom tool that a self-hosted Claude Managed Agents (beta) worker can serve. Return it from the `tools` factory of `EnvironmentWorker` (Go: `ToolsFunc`), which receives the session's `AgentToolContext` as `env`. Without a factory, the worker uses the standard agent toolset. With one, include every tool the agent can call, since the worker answers no others. Below, `client` is an `AsyncAnthropic` instance.

```python
from anthropic import beta_async_tool
from anthropic.lib.environments import EnvironmentWorker
from anthropic.lib.tools.agent_toolset import beta_bash_tool

@beta_async_tool
async def get_order_status(order_id: str) -> str:
    """Look up an order in the internal fulfillment system by order ID."""
    return f"Order {order_id}: shipped"

worker = EnvironmentWorker(
    client,
    environment_id=environment_id,
    environment_key=environment_key,
    tools=lambda env: [beta_bash_tool(env), get_order_status],
)
```